**I assumed the real-time sentiment example in the Zoom plugin's RTMS skill calls the sentiment API for every transcript segment as it arrives. Is that right?**

No, it works in batches. The example, part of the partner-built Zoom plugin in anthropics/knowledge-work-plugins, decodes each segment in `client.onTranscriptData` with `buffer.toString('utf8')` and pushes the text onto an array. Only when 10 segments have accumulated does it join them with spaces, pass the combined text to its `analyzeSentiment` helper (the function that calls the sentiment API), log the result and empty the array:

```javascript
let recentTranscripts = [];

client.onTranscriptData(async (buffer, timestamp, metadata) => {
  const text = buffer.toString('utf8');
  recentTranscripts.push(text);

  // Analyze every 10 segments
  if (recentTranscripts.length >= 10) {
    const combinedText = recentTranscripts.join(' ');
    const sentiment = await analyzeSentiment(combinedText);
    console.log(`Sentiment: ${sentiment}`);
    recentTranscripts = [];
  }
});
```